**Questions and answers: signing in to Emem and keeping material private**

*What is Emem, and where is it listed?*
Emem is a plugin that appears in the Claude marketplace at claude.com/marketplace/plugins/emem. Its listing presents it as signed-in memory for AI agents and says that this memory is grounded in the physical world.

*At what point does a user sign in?*
Sign-in happens at the moment of connecting. The listing's wording is "You sign in when you connect."

*Which sign-in methods are offered?*
There are four. A user can sign in with a passkey, with Google, with GitHub, or with the single sign-on that their company provides.

*What does Emem keep private?*
The listing names three kinds of material: notes, files and observations. It says that all three are kept private to the user's account.

*Do files have to leave the user's computer?*
According to the listing, they do not have to. Files can stay on the user's own machine, and in that arrangement only their tokens are sent. A token here is what gets transmitted for a file in place of the file itself.

*Does the stay-on-machine option apply to notes and observations too?*
The listing states this option for files. For notes and observations, its claim is that they are private to the account.